**Workspaces in the Claude Console**

Workspaces are collaborative spaces that exist inside a Claude Console organization. Their job is to let teams separate API resources by use case, so that work for one purpose can be kept apart from work for another while everyone stays in the same organization. There is a ceiling on how many can exist: each Console organization is limited to 100 Workspaces.